An accountant is taking on a new client, a dental supply distributor, and has to add a customer, a staff member, a product and a first invoice to the books. Before choosing a way to do this through Claude, he wants to see exactly which kinds of record can be added.

The Claude marketplace listing for NumbersGame MCP, which connects QuickBooks Online and Xero to Claude, shows its tools by name. The record-creation tools listed include `create_account`, `create_bill`, `create_bill_payment`, `create_class`, `create_credit_memo`, `create_customer`, `create_department`, `create_deposit`, `create_employee`, `create_estimate`, `create_invoice`, `create_item`, `create_journal_entry`, `create_payment` and `create_purchase`. Each name states the type of record that it creates. His four tasks map to `create_customer`, `create_employee`, `create_item` and `create_invoice`, so all of them appear on the list.